**Our pipeline counts tokens, uploads files, submits batches, and manages skills and Claude Managed Agents resources. That sounds like admin work. Does it need the top role in Claude Models on Google Cloud (Anthropic managed)?**

It doesn't. Every item on your list falls under `roles/claude.user` (Claude User). That IAM role starts with everything the read-only `roles/claude.viewer` role allows and adds creating and changing workspace resources. In Claude Models on Google Cloud (Anthropic managed), this covers sending messages and counting tokens, and it also covers managing batches, files, skills and Claude Managed Agents resources. What `roles/claude.admin` adds is the set of permissions checked on your Anthropic organization. Grant `roles/claude.user` on the project to the pipeline's identity.